Requesting access starts either with a message to your account team or with an application to the program that fits your use case, for instance the Cyber Verification Program. The step is necessary for Claude Mythos 5.2, which has the same capabilities as Claude Fable 5.2 but is offered only to organizations that have been verified through Anthropic's verification programs.